**Briefing: the inventory-planner skill in Anthropic's Small Business plugin**

*What it is.* inventory-planner is a skill in Anthropic's Small Business plugin, which lives in the anthropics/knowledge-work-plugins GitHub repository. It decides what a business should reorder, and when, from what is actually selling. For each item it computes sales velocity (units sold per day) over 7 days and over 28 days, projects a conservative stockout date, and sizes a 60-day reorder quantity. It then drafts purchase orders and vendor emails. Nothing is ordered and no vendor is emailed until the owner approves.

*When it applies.* The skill is intended for any conversation where stock comes up. Typical requests include "what do I need to reorder," "am I going to run out," "how much cash is sitting in the warehouse," "what is not moving," and "draft a PO for my supplier."

*Its premise.* Stock is cash the owner has already spent. An owner can run out of the item customers came for, or sit on goods nobody wants, and the skill holds that both problems show up in the sales history well before they hurt.

*Where the data comes from.* Shopify is the preferred source for sales and inventory levels, and Square and NetSuite work the same way. With no connectors at all, a CSV of sales history plus a stock-on-hand count, in two files or one, gives the same output. A clipboard count is accepted as legitimate input.

*Idle cash.* Slow items go on their own list and are never reorder candidates. The list covers zero-velocity items (no units in 28 days), overstock (more than 120 days of cover), and dead stock (no movement in 90 days). The skill totals the cash in them and calls that total usually the report's most surprising number and often its most useful.